Priya leads a small backend team that builds its services in Quarkus, and she has started using an AI coding agent for everyday tasks. She wants the agent to do more than edit files: she wants it to set up a new application and work with it directly. She also prefers tooling that comes from the makers of Quarkus themselves.

The Quarkus Agent plugin fits her request. It appears in the Claude plugin marketplace, where the listing names Quarkus as its maker. According to that listing, Quarkus Agent is an MCP server for AI coding agents to create, manage, and interact with Quarkus applications. To get it, Priya opens its marketplace page at https://claude.com/marketplace/plugins/quarkus-agent, which offers an install option and a "View source" link to the plugin's code.